**Q: Should I mark a customer as "linked" in my database whenever the browser comes back from Claude's approval page?**

Not on arrival alone. In Claude Platform's Linked billing (beta), a connection is the link between a customer's Claude organization and one of your user profiles. The callback to your redirect URI can carry an `error` parameter in place of the authorization code, and when it does, that connection was never made. After you verify `state` and `iss`, look for `error` before doing anything with a code:

```python
if "error" in params:
    raise PermissionError(params["error"])
```

Here `params` is a Python dict of the callback's parameters. Leave the customer unlinked in that branch. The `connection_id` you store for a linked customer comes from the code exchange, which follows only a callback that carries a code.